Whether the delegate has joined the organization decides how the Claude Compliance API identifies the person given a step of the Claude Enterprise admin setup checklist. For an email address that has not joined, the record has no member ID, and the address goes in `delegate_email`. For an organization member, no email address is included, and the member's tagged ID goes in `delegate_user_id`. This behavior applies to the `admin_setup_checklist_step_delegated` activity in the feed at `GET /v1/compliance/activities`.